An engineer who would rather review artifacts after a longer autonomous session than watch every edit can refine and approve a plan, then let Claude apply the changes with no prompt for each one. Combining this way of working with worktrees lets individuals and the team run work in parallel. The AI-native SDLC playbook from Claude Academy covers this Claude Code option under its name, auto mode.